**Q: `auto` and `any` sound like synonyms to me. What separates them in Claude's `tool_choice`?**

They differ on whether a tool call is optional. The `tool_choice` parameter of the Claude Messages API has four types:

- `auto` is the default, and Claude determines whether to call a tool.
- `any` makes a call mandatory, to one of the tools that you provided.
- `tool` makes a call mandatory, to the specific tool that you name.
- `none` prevents tool calls.

So `auto` can end in a plain answer, while `any` forces a call. The two forcing types, `any` and `tool`, carry a condition: models that don't accept forced calls, such as Claude Opus 5.6 and Claude Sonnet 5.6, respond to them with a 400 error. Claude Haiku 5.5 accepts them.